A customer-support chatbot vendor is building an internal admin panel with two buttons per client company: "check link" and "disconnect." The developer isn't sure which credential the panel's server should present to Anthropic.

In Claude Platform OAuth linked billing (beta), checking a customer's status and calling the unlink endpoint both require the app's operator service account. The server authenticates as that account with an access token obtained through Workload Identity Federation. The token has to come from a federation rule that carries the `workspace:developer` scope. Because that scope is the default, a rule left at its default setting already qualifies. If someone on the team changed the rule's scope, the developer should confirm it is `workspace:developer` before wiring up the buttons. Unlinking through `auth.claude.com` is a separate route that uses the app's client authentication instead.